# Worked Example: Teaching Claude Code to Launch a Server With a Database

Priya maintains a web server that needs a database and an env file before it starts. She wants Claude Code to confirm changes against the running app.

**First attempt.** She types `/run`, the bundled skill that launches and drives an app so that you can see a change working. It needs no setup. Like its companion `/verify`, it infers the launch from the project type (CLI, server, TUI or browser-driven) and from the contents of the README, `package.json` or `Makefile`. Her project is the kind for which that inference gets unreliable, because it needs more than a standard launch. A graphical session or a multi-step build would create the same difficulty.

**Recording the recipe.** Priya types `/run-skill-generator`. It gets the app running from a clean environment and captures what worked: the install commands, the env vars and the launch script. It commits the result as a per-project skill at `.claude/skills/run-<name>/`. From then on, `/run`, `/verify` and any other agent in the repo follow that recipe rather than rediscovering it. She runs the generator once and will run it again if the build or launch process changes.

**Confirming a fix.** After a code change she types `/verify`, which builds and runs the app to confirm that the change does what it should, without falling back to tests or type checks.

**Had she skipped the generator.** With no recorded recipe, `/verify` writes what worked to `.claude/skills/verify/SKILL.md` at the repo root, or in the touched package directory of a monorepo. At the repo root that skill replaces the bundled `/verify`. Claude edits it only after it steered a run wrong, so it can be committed without per-session diffs.